Budget enforcement in Claude Managed Agents is a check that runs ahead of every model request. At that point the platform looks at the session's consumed list cost and compares it with the cap. If the cap has been reached, the thread that was about to call the model is paused. Because the test happens before a request and not during one, a request that was allowed through can be the one that crosses the cap.